**What goes after `Bearer` on Google Cloud (Anthropic managed)**

An Anthropic API key isn't the credential for updating a telemetry destination, an OpenTelemetry endpoint for exported spans, through Google Cloud (Anthropic managed). The request to this beta operation still has an `Authorization: Bearer` header, as the direct Claude API call does, but the value is a Google access token. That token comes from Application Default Credentials, and the shell fetches it inline with the `gcloud` command shown here:

```bash
-H "Authorization: Bearer $(gcloud auth application-default print-access-token)"
```